A developer adding tools to a cycling route planner in Go reuses the conversation-building code from an earlier, non-beta call to Claude. Once that slice is handed to the tool runner, the compiler rejects its type.

The tool runner in the Anthropic Go SDK is a beta feature that loops over tool calls automatically, and it is created through `client.Beta.Messages.NewToolRunner`. Its messages use the Beta-namespace types, the ones with `Beta` in their names. The `Messages` field of `anthropic.BetaMessageNewParams` takes a `[]anthropic.BetaMessageParam`, built with the matching helpers:

```go
Messages: []anthropic.BetaMessageParam{
    anthropic.NewBetaUserMessage(anthropic.NewBetaTextBlock("What's the weather in Paris?")),
},
```

Three names carry the marker here. `BetaMessageParam` is the slice's element type, `NewBetaUserMessage` builds the user turn, and `NewBetaTextBlock` builds the text inside it. Rewriting the route planner's opening message with all three gives the runner the types it expects.